**Q: Our collector shows `Bootstrap skill failed to load` from the Claude for Microsoft 365 add-in. One record says `AbortError` and another says `http_error`. Are these the same problem?**

They are different failures. The add-in sends that warning record to your OpenTelemetry collector for each admin-provisioned skill, one listed in your bootstrap endpoint's `skills` array, that it couldn't load. The record's `reason` field tells you why. `AbortError` and `TimeoutError` both mean that the skill file's download took more than 15 seconds, a limit that includes time spent waiting for a connection. `http_error` means that the server hosting the file answered with an error status, and you can read that status in the record's `http_status` field. The record doesn't name the skill.